Newsroom software sold to a regional newspaper lets reporters ask Claude for headline ideas. Anthropic already sees the paper as one customer, and the developer would like it to distinguish individual reporters too, without registering each of them.

A Claude API user profile represents the company as a whole, so the paper keeps a single one. For a request from one identifiable person, you can optionally add `metadata.user_id` to the Messages request. In the Anthropic Python SDK:

```python
client = anthropic.Anthropic()

message = client.messages.create(
    model="claude-opus-5-6",
    max_tokens=1024,
    messages=[{"role": "user", "content": "Suggest five headlines."}],
    metadata={"user_id": "reporter-204"},
    user_profile_id=profile_id,
)
```

`user_profile_id` names the newspaper, and `user_id` names the reporter. This `metadata` object belongs to the request. It is separate from the `metadata` field on the user profile itself.